Part 3 of the cold-start interview in the privacy-legal plugin, published in Anthropic's claude-for-legal GitHub repository, is titled "House style" and is budgeted at 1-2 minutes. It asks how the team handles two kinds of work: privacy impact assessments (PIAs) and data subject access requests (DSARs). The interview is run by the `cold-start-interview` skill, which records what it learns in the plugin's practice profile, a CLAUDE.md file that the other skills read.